A local Model Context Protocol (MCP) server that a user installed earlier keeps working normally after the client adds consent dialogs. Consent, meaning a displayed command plus the user's explicit approval, is required only in new installation flows, such as adding another local server through one-click configuration. This split between existing installations and new ones is part of the migration path in SEP-1024, a Final proposal created on 2025-07-22.